**`GCP_WORKLOAD_IDENTITY_PROVIDER` and `GCP_SERVICE_ACCOUNT`**

`GCP_WORKLOAD_IDENTITY_PROVIDER` and `GCP_SERVICE_ACCOUNT` are the two repository secrets for running the Claude Code GitHub Action through Google Cloud's Agent Platform. The first holds the full resource name of the Workload Identity provider, which is the GitHub OpenID Connect (OIDC) provider in your Workload Identity Pool. The second holds the email address of the service account that the pool is allowed to impersonate. Both go in the repository where the Claude Code GitHub Action runs, and both are needed for this provider.